**Q: Let me check my understanding of the MCP TypeScript SDK v2: over HTTP, the function that builds my server runs again for every request, but over stdio it runs just once?**

That's right. The function in question is the server factory, `createServer()`, which builds an `McpServer`. `serveStdio(createServer)` calls it once for the stdio connection. `createMcpHandler(createServer)` calls it once per HTTP request, so the HTTP server keeps no state between requests and scales horizontally as-is.

Supporting both does not require two programs. One file can serve both transports, and the complete example in the Node/TypeScript v2 guide of Anthropic's mcp-builder skill picks one of them from the `TRANSPORT` environment variable.